People type meeting numbers into a property agency's Android app in all sorts of ways: some add spaces, others paste text with dashes. Mireille, who tests the app, asks the developers what form the value should take before it is used, and whether to keep it as a number or as text.

One guardrail in the Android Join/Start Pattern settles both questions: "Normalize meeting identifiers as strings of digits." The pattern is an example in the Meeting SDK skill of the partner-built Zoom plugin, found in Anthropic's knowledge-work-plugins repository.

The identifier is thus held as a string, and that string contains digits only. The rule connects to the join (attendee) flow, where the app executes the join with a normalized meeting number plus the passcode. Mireille writes test cases in which spaced and dashed input must be reduced to a digits-only string before the app joins the Zoom meeting.